Claude in Chrome works across a calendar and a CRM through browser use, meaning that Claude navigates the websites inside the user's existing browser sessions. When someone is already logged into Google Calendar and Salesforce in Chrome, Claude operates through those sessions to log sales calls. Because of this, the workflow needs no API configuration, no integrations to configure and no IT tickets. The extension is available to all paid plan users.